# Anatomy of a Claude Tag identity token

When Claude calls a system connected through Claude Tag's Federated agent access, it presents a signed JSON Web Token (JWT) instead of a stored credential. The payload below, with made-up IDs, belongs to a token sent to a gateway registered as `https://gateway.example.com` for a request from one Slack channel.

```json
{
  "iss": "https://identity.anthropic.com/agents",
  "sub": "wimse://identity.anthropic.com/org/org_01Hx7rQkPzT9sN3mVbJw2eYd/agent/cagt_01Mz4kVnXr8TqWb2pLsJ7hYe",
  "aud": ["https://gateway.example.com"],
  "iat": 1756600000,
  "nbf": 1756599985,
  "exp": 1756600600,
  "jti": "MX4KT2R7WBH5QZ3NDJ6PVA25FC",
  "tenant": "org_01Hx7rQkPzT9sN3mVbJw2eYd",
  "agent_id": "cagt_01Mz4kVnXr8TqWb2pLsJ7hYe",
  "profile_id": "capp_01Qw9tHnKj5Rz3mXb7PvL2cY",
  "platform": "slack",
  "slack_workspace_id": "T01HX7RQKPZT",
  "slack_channel_id": "C01MZ4KVNXRT"
}
```

**Identity.** The subject, `sub`, follows the pattern `wimse://identity.anthropic.com/org/<organization ID>/agent/<agent ID>`. Two claims restate its halves: `tenant` holds the value after `org/`, and `agent_id` holds the value after `agent/`.

**Origin and destination.** The issuer, `iss`, is the same for every Claude Tag organization. The audience, `aud`, is an array with exactly one element, here the gateway's registered address.

**Time.** All three timestamps count seconds since the Unix epoch. `iat` marks when the token was issued. `nbf`, the not-before time, sits 15 seconds earlier at 1756599985; that offset is current behavior and may change. `exp` falls 600 seconds after `iat`, so the token lives for 10 minutes.

**Context.** `jti` is a unique ID for the token. `profile_id` starts with `capp_`, names the bundle that the connection belongs to, and is informational. `platform` is `"slack"`, and the two Slack claims identify the workspace and channel where Claude is acting.

A real token can also hold opaque claims that this example omits. A verifier ignores them and never bases an authorization decision on them.